Step 1 of the board-minutes skill in Anthropic's corporate-legal plugin identifies the meeting. If the calendar connector is authorized, Claude searches events for terms including "Board of Directors", "Board Meeting", "Audit Committee", "Compensation Committee", "Comp Committee", "Nominating", "Nom/Gov", "Governance Committee" and "Special Committee". The search looks 30 days forward. When no upcoming meeting is found, it looks 14 days back, on the reasoning that minutes are often drafted after the fact.